**What should my Python moderation function return for a harmless message, when Claude's JSON has no explanation in it?**

Return an empty list for the categories and `None` for the explanation. Anthropic's Claude API moderation example prompts for `violation`, `categories` and an optional `explanation`. It reads `violation` first and looks at the other two fields only when that value is true. Here `assessment` is the dictionary parsed from Claude's reply:

```python
contains_violation = assessment["violation"]

violated_categories = assessment.get("categories", []) if contains_violation else []
explanation = assessment.get("explanation") if contains_violation else None

return contains_violation, violated_categories, explanation
```

With `.get`, the same defaults also apply if a flagged message comes back without one of those keys, so callers always receive three values.